Tom owns three gyms and admits that when a spreadsheet arrives he glances at whatever opens first and closes it. If the key numbers are on the fourth sheet, he never sees them.

The report-builder skill in Anthropic's small-business plugin plans for readers like him. Its output template fixes the tab order of the XLSX workbook Claude builds, because owners open the first tab and often stop there:

1. **Summary**, with the same metrics as the chat summary, shown as a clean table with comparisons.
2. **One tab per metric group**, such as sales by location, AR aging (accounts receivable sorted by how overdue they are) and labor detail.
3. **Raw data**, holding everything pulled, unmodified.

Tom gets the headline metrics on the tab he actually opens, and the breakdowns follow in order if a number makes him look further.